**Q: Microsoft Ads Optimizer shows "Verified" in the Claude marketplace. So Anthropic built it?**

No, the plugin is made by Automations.app. "Verified" is its developer tier, and the marketplace defines the tier this way: "Verified plugins come from developers whose identity Anthropic has verified." The label therefore tells you that Anthropic has verified who the developer, Automations.app, is. In the marketplace, Microsoft Ads Optimizer is listed under two categories, Marketing and APIs.